**Late detection in quiet hours, knowingly tolerated in an oncall-kit example**

Checkout degradation during quiet hours may be noticed late if the sitrep, the on-call situation report, has only real-traffic signals to draw on. That happens to the invented web shop in anthropics/oncall-kit because it has no synthetic-checkout probe connected. The shortfall is not fixed in the example. It is marked as accepted for now at the Interview phase, dated 2026-06-02, and recorded that way under the Gaps heading of `STACK.md` in the fictional run1-webshop example.